High-resolution image support on Claude 4.7 and later models provides extra fidelity for computer use, screenshot understanding and dense documents. The trade-off is token usage: one image can take up to roughly three times as many visual tokens (28×28-pixel patches) as it would on a standard-tier model such as Claude Haiku 4.5. Applications that have no need for the added detail can downsample images before sending them to control cost. Resizing ahead of the upload also minimizes latency and makes coordinate-based workflows simpler.